"Start with these" is the heading in the chat summary where the lead-finder skill, from Anthropic's Small Business plugin, presents its top prospects. The skill's output template tells Claude to list 10 of them. Each entry names the company, gives its size and location, states the signal (the event that makes it timely to approach) with its date and source, and adds the contact's name, title and how to reach them. The template's reasoning is that ten "is what an owner will actually read before deciding whether the list is any good."